About 90 days is the common lifetime of a Zoom OAuth refresh token, though only some flows provide one. An app gets a refresh token through User OAuth or Device Flow. It gets none through Server-to-Server (S2S) OAuth or the Chatbot flow. The approximate figure, qualified as "commonly", and the split between the flows both come from the OAuth flows guide in the Zoom plugin for Claude, part of Anthropic's knowledge-work-plugins repository.